**Turning a connector listing into a Claude plugin**

Converting a connector listing into a plugin was a future ability, not yet a current one, when Anthropic described it to developers on September 25, 2026. The same announcement addressed the components from which plugins are made, saying they would remain building blocks and keep being listed in the Claude directory. Those components are skills and MCP connectors.